**I have a telemetry destination's ID and I'm using Anthropic's Go SDK. I figured editing it would be a PATCH or PUT, and that every call needs a params struct. Right?**

Neither assumption holds. In anthropic-sdk-go, the three methods for one destination share the path /v1/organizations/telemetry_destinations/{destination_id}: `Get` uses GET, `Update` uses POST, and `Delete` uses DELETE. Only `Update` takes a struct, `anthropic.OrganizationTelemetryDestinationUpdateParams`. `Get` and `Delete` need just the context and the ID string.

```go
dest, err := client.Organization.TelemetryDestinations.Get(ctx, destinationID)

// body is an anthropic.OrganizationTelemetryDestinationUpdateParams
updated, err := client.Organization.TelemetryDestinations.Update(ctx, destinationID, body)

deleted, err := client.Organization.TelemetryDestinations.Delete(ctx, destinationID)
```

The return types differ as well. `Get` and `Update` give back `*anthropic.TelemetryDestination`, whereas `Delete` gives back `*anthropic.DeletedTelemetryDestination`. Each comes paired with an error.